The Plugins API is available to Claude Enterprise organizations only. This applies to its Remove Plugin Installation Setting endpoint, `DELETE /v1/organizations/plugins/{plugin_id}/installation_settings/{target}`, which deletes an organization-owned Plugin's installation setting for the organization or for one RBAC Group. Claude Platform (Claude Console) organizations cannot use the Plugins API, and neither can organizations that have HIPAA readiness enabled.